**Does Anthropic make a coding tool I can use without leaving my shell?**

*I spend the whole day in a terminal and don't want to keep switching windows to ask Claude about my code. Is there something built for that?*

Yes, it's called Claude Code. Anthropic built it as an agentic coding assistant that runs in your terminal, so Claude is available right at the command line while you program. "Agentic" means it behaves as an AI agent: it uses tools and carries out tasks that take several steps, in addition to replying with text. For someone who already works from a shell, Claude Code is the Anthropic product that brings help with programming tasks into that same place.